MCP tunnels, a feature generally available on Claude Enterprise, connect Claude to MCP servers running inside an organization's private network. Anthropic's changelog states that the connection works without the organization opening inbound firewall ports. A diagram published with the announcement shows Claude beside a private network, with a single tunnel linking out to several MCP servers.